"Native Meeting SDK Multi-Platform Delivery" and "Native Video SDK Multi-Platform Delivery" are two guides in the use-case index of `zoom-general`, part of the partner-built Zoom plugin in anthropics/knowledge-work-plugins. Both standardize delivery with shared auth and version controls. The Meeting SDK guide spans Android, iOS, macOS, and Unreal, while the Video SDK guide spans Android, iOS, macOS, and Unity. The index separately lists "Flutter Video Sessions" for Video SDK sessions in Flutter mobile apps and "React Native Video Sessions" for custom video sessions in React Native.